A package install that Claude runs in Claude Code can fail on macOS, Linux, or WSL2 after the developer signs in to the organization. One cause is that shell commands are running in a sandbox and the needed host isn't on the organization's list. That list is **Allowed egress hosts**, on the Enterprise Admin Console's **Capabilities** page. The terminal is unaffected when the list includes a `*` entry, or when it contains nothing except **Package managers** and **Public web pages (web fetch)**.